# Worked Example: Repairing a Leaky React Integration of the Zoom Meeting SDK

Consider a React app built on the Zoom Meeting SDK for Web with two faults: browser memory grows over time, and initializing Component View, the view driven through a `client` object, throws "Cannot read property of null". The troubleshooting guide of the partner-built Zoom plugin (`anthropics/knowledge-work-plugins`) covers both.

The first fault comes from this line in the component body:

```javascript
function App() {
  const client = ZoomMtgEmbedded.createClient(); // Created every render!
}
```

Each render makes a new client, which produces multiple SDK instances and memory leaks. The repair stores the client in a ref and creates it inside an effect with an empty dependency array, only when the ref is still empty:

```javascript
function App() {
  const clientRef = useRef<typeof client | null>(null);
  
  useEffect(() => {
    if (!clientRef.current) {
      clientRef.current = ZoomMtgEmbedded.createClient();
    }
  }, []);
}
```

The null error has a separate cause: the container element was not ready. The app had set `zoomAppRoot` to `document.getElementById('meeting')`, which might be null. A ref on the div solves it:

```javascript
const containerRef = useRef<HTMLDivElement>(null);

useEffect(() => {
  if (containerRef.current) {
    client.init({ zoomAppRoot: containerRef.current });
  }
}, []);

return <div ref={containerRef} />;
```

If memory still climbs, two other listed causes remain: missing cleanup on unmount, and event listeners that were never removed. For code that initializes through `ZoomMtg.init()`, the guide shows `leaveOnPageUnload: true` as automatic cleanup.